# Building the `tools` Array: Built-In and Custom Entries Together

An agent in Claude Managed Agents (beta `managed-agents-2026-04-01`) can hold Anthropic's built-in toolset and your own tools in a single list. This body for `POST https://api.anthropic.com/v1/agents` does both:

```json
{
  "name": "Code Reviewer",
  "model": "claude-opus-5-6",
  "system": "You are a senior code reviewer. Be thorough and constructive.",
  "tools": [
    {
      "type": "agent_toolset_20260401",
      "default_config": { "permission_policy": { "type": "auto" } },
      "configs": [
        { "name": "web_fetch", "enabled": false },
        { "name": "web_search", "enabled": false }
      ]
    },
    {
      "type": "custom",
      "name": "run_linter",
      "description": "Run the project linter on a file",
      "input_schema": {
        "type": "object",
        "properties": {
          "file_path": { "type": "string", "description": "Path to lint" }
        },
        "required": ["file_path"]
      },
      "permission_policy": { "type": "auto" }
    }
  ]
}
```

The `system` string states the agent's role and manner, in this case a thorough, constructive senior reviewer.

The first entry is the built-in toolset, `agent_toolset_20260401`. Its `configs` list names individual tools, and here it disables `web_fetch` and `web_search`. Turn either on only when the job as described needs the web.

The second entry has `"type": "custom"`. A custom tool is one your own code runs, and `input_schema` is a JSON Schema describing its inputs. `run_linter` takes an object with one required string, `file_path`.

Both entries select the `auto` permission policy, but at different depths. The toolset nests `permission_policy` inside `default_config`, while the custom tool carries it as a direct field. With `auto`, a call can pause until you approve it. If nobody is watching the run, answer `deny`, and never answer `allow` to every paused call.